**`confirm` can't tell a purchase from any other click**

`confirm`, the approval callable in the beta computer toolset for Claude's Python and TypeScript SDKs, is handed two things: the tool being called and that call's input. The screen is not among them. A checkout or a sent message shows up as a plain `left_click`, `type` or `key`, with nothing marking its consequence. Since the call alone doesn't reveal the effect, decide which tools need approval by looking at the applications that Claude can reach on that desktop.